`store.database_url` determines which database the other connection strings of a self-hosted Claude Managed Agents deployment must reach during an upgrade from 0.17.0 or earlier. If you set `store.control_database_url`, `store.listen_database_url`, or both, point each at that same database. When the strings reach different databases, the migration or the server fails. The check applies to those two settings only if you have set them.